The Claude Academy course "AI Fluency: Framework and Foundations" recommends approaching AI as a thinking partner rather than just a tool. It pairs this stance with a commitment to four values: effectiveness, efficiency, ethics, and safety. According to the course, a person who does both is well-positioned to navigate the future of human-AI collaboration.